`has_more` and `next_page` drive pagination in `GET /v1/organizations/analytics/cost_report`, the legacy Claude Enterprise cost report (scope `read:analytics`). When `has_more` is true, pass the opaque cursor in `next_page` as the `page` parameter and leave the other parameters unchanged. When `has_more` is false, `next_page` is null. A cursor can expire after the underlying data refreshes; the request then returns HTTP 410 and pagination must restart from the first page. Here `$NEXT_PAGE` holds the previous response's cursor:

```bash
curl -G https://api.anthropic.com/v1/organizations/analytics/cost_report \
    -H "Authorization: Bearer $ANTHROPIC_API_KEY" \
    -d 'starting_at=2026-09-01T00:00:00Z' \
    -d "page=$NEXT_PAGE"
```